**Only an email address is known: how is that person added?**

Calls that edit an Anthropic organization's members in the Claude Admin API work from a `user_...` ID. For someone known only by email address, the route is an invitation, which names the address together with the role the person should get. In Python (SDK releases from August 26, 2026 on), the method for this is `client.beta.organization.invites.create()`; this example offers the `developer` role:

```python
client.beta.organization.invites.create(email="user@example.com", role="developer")
```